**Why an accepted web tool setting can fail later in a Managed Agents session**

*Q: The agent config passed validation weeks ago, so it should be good for good, right? Today a session emitted `session.error` over a web tool setting and stopped.*

Passing validation at create time is not permanent. A Claude Managed Agents session checks the `web_search` / `web_fetch` configuration again when it first initializes the tool. If a setting that was accepted earlier is no longer valid at that point, the session emits `session.error` and moves to `idle`.

It does not retry, so waiting won't get it moving. The configuration has to be corrected through a session tools update, and the session then needs a new `user.message`. Update the agent too, so that sessions created later get the corrected setting.